Cached material from an earlier query and fresh material from a live lookup can back the same answer in the Claude Messages API, with no need to pick one delivery style. The cached part travels as top-level content in a user message, the live part comes back from a custom tool, and both use the same block type, `search_result`. When citations are turned on for all of them, `claude-opus-5-6` attributes text to either kind. This mix is not available in Managed Agents, where only tool results may carry these blocks.